`gcloud storage ls` with `--recursive --long`, pointed at `slab/`, shows whether a Google Cloud customer-owned bucket in Enterprise Frontier Safeguards (EFS, in beta) has stopped receiving data. After taking workspaces off the bucket, send test requests with no sensitive data from each one and rerun the listing, with your own bucket name and organization ID, until nothing new appears. Don't treat the **Draining** status (`draining` in the Admin API) as proof, because it can show early and has no end date.

```bash
gcloud storage ls --recursive --long gs://acme-claude-retention/8a3f2c1e-5b7d-4e9a-a1c6-2f4e8d0b7c35/safeguards-data/slab/
```